A law school clinic asks different intake questions depending on the practice area, and a supervising professor may already have intake forms for the clinic. In Anthropic's claude-for-legal legal-clinic plugin, the cold-start setup takes the professor's form or forms and uses them to populate one question file per practice area:

```
references/intake-templates/[area].md
```

If no form is provided, built-in default questions apply instead. The skill that relies on these files is client-intake, invoked with `/legal-clinic:client-intake`.